A sports-recap widget receives match summaries as streamed JSON from whichever model an editor selects. Its developer notices tinier fragments from Claude Fable 5.2 than from Claude Opus 5.6 and suspects a network problem.

The cause is the model group. For structured outputs on the Claude API, the earlier models are Claude Mythos Preview and every model with a version number of 5.5 or lower. Claude Fable 5.2 and Claude Haiku 5.5 both belong there, while Claude Opus 5.6 is a later model. Earlier models stream structured outputs in smaller pieces than later ones, so the widget shouldn't assume one fragment size.

Other differences follow the same boundary. Earlier models don't return the `schema_enforcement_failed` stop reason, can change the capitalization of enum values, and can skip an optional property listed before a required one.